Does a Claude API integration that processes protected health information (PHI) need zero data retention (ZDR) as a second layer? It does not. ZDR is the arrangement under which prompts and responses are not stored at rest after the API response returns, except where needed to comply with law or combat misuse. For PHI, Anthropic points organizations to a different arrangement that is sufficient without ZDR stacked on top, and that arrangement is HIPAA readiness.